Investors have filed a class action in federal court claiming that a software company's executives lied about revenue. The company's litigation counsel notices that the complaint says little about what the executives actually knew. The §10(b) / Rule 10b-5 securities fraud template in the claim-chart skill of Anthropic's litigation-legal plugin speaks to this in its jurisdiction caveat.

PSLRA heightened pleading standards apply in federal court. Under them, scienter must be pleaded with particularity giving rise to a strong inference. The template describes scienter as intent to deceive, manipulate, or defraud, or at minimum recklessness. The caveat adds a second warning for the class stage: class certification requires additional *Halliburton* / *Amgen* analysis, beyond the template's six baseline elements. The template is a baseline and not the controlling law, and the plugin's outputs are drafts for attorney review.